"We have a network policy, so nothing else in the cluster can touch those pods," says a developer at a car-wash franchise who is linking Claude to the maintenance tools. That holds only under a condition.

In a Claude Enterprise MCP tunnel installed with Helm, every pod runs both the tunnel client and the stack's proxy. The chart uses the name `gateway` for the pods and for the proxy. This proxy doesn't authenticate whoever calls it, so a process that reaches it has a path to the MCP servers behind it.

The chart ships a NetworkPolicy that blocks all ingress to these pods, but the block takes effect only if the cluster's network plugin enforces the policy. The developer's next task is to check that the plugin in this cluster really does enforce it.